**Q: I was going to call my Claude Code plugin agent `my_agent`, but a teammate says underscores aren't allowed in agent names. Is she right?**

She is. The agent-development skill in Anthropic's plugin-dev toolkit lists `my_agent` among its bad examples for the `name` field, the agent's identifier, because underscores are not allowed. Its other rejected names are `helper`, which is too generic, `-agent-`, which starts and ends with a hyphen, and `ag`, which is shorter than 3 characters.

The names it gives as good examples are `code-reviewer`, `test-generator`, `api-docs-writer` and `security-analyzer`. All four use lowercase words joined by hyphens. The case of `helper` shows that a name with valid characters and length can still be rejected for being vague.